# Worked example: continuing a Bedrock terminal session in Claude Desktop

A developer at a company with a third-party (3P) deployment of Claude Desktop on Amazon Bedrock had been working in a Claude Code terminal session on a remote host. That session was Bedrock-only. She wanted to carry on in the desktop app, which ran v6.28899.6 (2026-11-20).

**Continuing the session.** She opened a new SSH session to the host in the Code tab and entered:

```
/resume
```

That release had added `/resume` for this case in 3P deployments. The terminal session was copied to her computer.

**Starting a recurring task.** Next she used `/loop`. Under v6.28899.6, a new recurring task in a 3P Code session ran for up to 30 days, where the earlier limit had been 7. Because it was on an SSH host, it could keep using the company's provider after she closed the app. An administrator could turn off all scheduled tasks by setting `scheduledTasksEnabled` to `false`, which applied from each session's next start.

**A missing plugin.** One of her project-scope plugins wasn't on the host. A breaking change in v6.28899.2 (2026-11-19) explained it: SSH sessions disregarded the project's plugin settings on her computer, so project- and local-scope plugins didn't reach the same path on the host. She could install it there or at user scope. A user-scope plugin that the project had turned off did reach the host, as no managed or user setting stopped it.

**Versions.** Her administrator had no new helper to add between the releases. Both v6.28899.2, which bundled Claude Code 2.1.328, and v6.28899.6 used SSH helper e7672c0ae0f00f48e6a334d0647132f6490a5f6c, with launcher contracts 1 (sessions) and 2 (plugin commands).